**Q: My SSH remote session in Claude Desktop won't connect. The server is up, so this has to be a Claude bug, right?**

Not necessarily. Three separate things can each stop an SSH connection from Claude Desktop:

- **The host allowlist.** Your organization's `sshHostAllowlist` setting may be unset, empty, or missing the host or one of its jump hosts.
- **The host's key.** It may have changed, or it may be absent from the device's `~/.ssh/known_hosts` and not trusted in the app.
- **The device's SSH client.** For example, Claude Desktop's built-in client may have made the connection when the host needs the device's OpenSSH client.

The error card's title and its **View details** text help you tell which one applies.